**Practice problems: judging evidence while lowering Claude effort**

Each problem concerns an eval-driven attempt to reduce the cost of a Claude app. A cell is one model at one effort level.

**Problem 1.** An app already uses a current-generation Claude model with a tuned prompt, and its owner wants a modest trim. Which cells belong in the plan?

*Answer.* This is steady-state tuning, where entering from the bottom is defensible. Begin at the present effort setting and sweep downward. The plan must also contain one probe of the next model tier up at low effort.

**Problem 2.** To shorten the sweep, the owner proposes testing only the lowest and highest effort levels and interpolating between them. What can go wrong?

*Answer.* Interpolation assumes a smooth, rising curve. Effort-versus-score curves are specific to each model family and are not always monotonic. Measured cases include a family whose medium setting beat its high setting, and a curve with a knee that endpoint sampling cannot reveal. The middle setting needs its own measurement.

**Problem 3.** Two cells each get one eval pass on a small set. Both clear the quality floor, and one scores a few points higher. Is it the better cell?

*Answer.* The data cannot say. One pass is pass/fail evidence, because sampling alone can shift a result by several points. In a recorded small-set example the swing was about 8 points, ±6 across repeats. The supportable statement is that both cells passed on that run.

**Problem 4.** What can be read from those single runs?

*Answer.* Telemetry: realized thinking tokens, output tokens and tool rounds per case. These are the honest single-run signals, and small score differences are not.